**Variables that no longer reach a self-hosted runner's sessions**

Operators of Claude Code's self-hosted runner who inspect a session's environment after upgrading to 2.1.295 will find that the runner forwards three fewer variables. The release of October 8, 2026 ended that forwarding, so setups should not count on the runner to supply them. The variables affected were `CCR_AUTO_MODE_SOFT_DENY`, `CCR_AUTO_MODE_ENVIRONMENT` and `CCR_AUTO_MODE_ALLOW`.